**Security Contact and Notice of Changes (Cyber Verification Program)**

Security Contact is an All Access Levels requirement of Anthropic's Cyber Verification Program (CVP): the customer provides a named person who may receive security and misuse alerts and is able to act on them. A related requirement, Notice of Changes, gives the customer thirty (30) days to notify Anthropic of a material change to its security posture, ownership, headquarters, or security contact. Grants held by an individual are the exception, since only Incident Reporting, Cooperation, and Ongoing Review from this group apply to them.